Grant proposals drafted by a nonprofit's writing assistant have always fit under a length ceiling chosen two models ago, and the instructions behind them date from the same period. The maintainer plans to change the model ID to `claude-opus-5-6` and leave both alone.

Both deserve another look. Whichever model the Messages API code migrates from, the move to Claude Opus 5.6 includes revisiting the output token limit, which is the cap on how many tokens a response can contain, and reviewing the prompts.

Thinking can't be turned off on Claude Opus 5.6. Code coming from Claude Opus 5, the Opus 4 models, Claude Sonnet 5.5 or Claude Sonnet 5 has to budget for thinking tokens. Prompt edits that change `system` should be applied in new conversations; applying them to a running conversation might require dropping the failing blocks.